**State isolation between execution environments**

State isolation on the Claude API means that variables, files and other state do not persist between the code execution tool's sandbox and a client-side execution environment, such as the developer's own Bash tool or REPL. A result crosses over only when it is written explicitly into a subsequent tool call. A system prompt can say so:

```text
- Variables, files, and state do NOT persist between different execution environments
- If you need to pass results between environments, explicitly include outputs in subsequent tool calls rather than assuming shared state
```